Invezgo's listing in the Claude marketplace gives four example prompts for its Indonesian stock market connector. They are "Who are the biggest shareholders of BBRI?", "Show foreign net buy for BBCA this week", "Which brokers accumulated TLKM over the last month?" and "Summarize my portfolio performance". The first three ask about market data, and the last concerns the user's own Invezgo account.